Tomás, a contractor writing a Linux viewer for a language school's online lessons, has a library for fast color conversion installed. He is unsure what row length to give it for each part of the picture.

The Video SDK Linux guide in the Zoom plugin (part of Anthropic's knowledge-work-plugins repository) answers with its libyuv version of `ConvertYUV420ToRGB`, which is one call to `libyuv::I420ToRGB24`. Each buffer is followed by its stride, the length of one row. The Y (luminance) plane is full resolution, so its stride is `width`. The U and V (chrominance) planes are smaller and each use `width / 2`. The RGB output holds three bytes per pixel and uses `width * 3`. The frame's `width` and `height` come last.

```cpp
void ConvertYUV420ToRGB(char* yBuffer, char* uBuffer, char* vBuffer,
                        int width, int height, unsigned char* rgbBuffer) {
    libyuv::I420ToRGB24(
        (const uint8_t*)yBuffer, width,
        (const uint8_t*)uBuffer, width / 2,
        (const uint8_t*)vBuffer, width / 2,
        rgbBuffer, width * 3,
        width, height
    );
}
```